Minutes after saving a new workspace with the company bucket chosen, a developer at a ceramics factory sends one trial prompt to an internal kiln-scheduling assistant. The bucket is still empty. Is it fine to let the plant staff in?

Not yet. Under Enterprise Frontier Safeguards (beta on Claude Platform), a bucket chosen for **Sealed Safety Data storage** takes effect after a delay. Meanwhile, Sealed Safety Data (encrypted prompts, responses, and model reasoning) might go to Anthropic-managed storage. That holds for new workspaces and for organizations with Legacy Zero Data Retention (ZDR). The exception is an existing **Legacy ZDR** workspace getting its first bucket.

Send only test requests without sensitive data, watch for the first new object under `slab/` or `safeguards-data/slab/`, then wait 10 more minutes. If another workspace already writes to that bucket, new objects prove nothing, so ask your Anthropic account team first.